# How to follow the guardrails for a Zoom Contact Center Android integration

The `contact-center/android` skill in the partner-built Zoom plugin for Claude (repository anthropics/knowledge-work-plugins) sets hard guardrails for apps that use the Zoom Contact Center SDK for Android. Arranged from startup to shutdown, they give the following sequence.

1. **Initialize at application start.** The SDK is to be initialized in `Application.onCreate`. The SDK's manager is `ZoomCCInterface`.
2. **Describe the channel.** Use a `ZoomCCItem`, which defines the channel along with its identifiers.
3. **Choose the identifier that matches the channel.** Chat, video and ZVA take `entryId`. Scheduled callback and campaign mode take `apiKey`.
4. **Release on teardown.** Services must be released when the integration is torn down.

Several supporting files ship with the skill, and each covers a different part of the work:

- `concepts/sdk-lifecycle.md` deals with the SDK lifecycle.
- `examples/service-patterns.md` holds service patterns.
- `references/android-reference-map.md` is a reference map for Android.
- `troubleshooting/common-issues.md` collects common issues.
- `RUNBOOK.md` is a 5-minute preflight and debugging checklist.

A developer adding a video channel would move through the steps in order: initialize in `Application.onCreate`, define the video channel in a `ZoomCCItem` with an `entryId`, and release the services on teardown. If the same developer later added a scheduled callback, step 3 would change to `apiKey`, while the initialization and release rules would stay the same.